**Q: I maintain a command-line tool and we also ship a Claude Code plugin for it. Can the tool nudge Claude Code users to install the plugin?**

Yes, provided the plugin is in the right marketplace. Have your CLI or SDK detect that it is running inside Claude Code and write a one-line `<claude-code-hint />` tag to stderr. Claude Code picks up that line and offers the user an install prompt:

```text
<claude-code-hint v="1" type="plugin" value="example-cli@claude-plugins-official" />
```

The mechanism works only for plugins listed in `claude-plugins-official` or in another marketplace that carries one of Anthropic's official marketplace names. The community marketplace, `claude-community`, is not among those names, so a plugin listed only there can't be recommended this way.